A developer at a logistics firm is building a tool that posts shipment alerts into Zoom chat. She doesn't want to hardcode where each alert lands, so dispatchers should choose the room themselves, and now and then a team may need a new room.

Both needs match the two typical use cases for channel management in the Zoom Team Chat API, as given by the team-chat skill of the Zoom plugin. That Claude plugin is in the partner-built section of Anthropic's knowledge-work-plugins GitHub repository. The first use case is listing the channels a user can see, so that the user can pick a destination. The second is creating channels, where the API and account policy support it.

Her tool can therefore show each dispatcher a list of their visible channels to choose from, and offer channel creation only where that condition holds.